**I'm new to this. Is there a built-in memory feature in the Claude API, and is it basically a key-value store?**

There is a built-in one, and it is file-based. The Claude API provides memory natively as the `memory_20250818` tool. A key-value store only lets you save a value under a key and load it later. The `memory_20250818` tool offers full file operations instead: Claude can view a directory or a file, create a file, replace a string inside it, insert text at a line, delete, and rename. Keep in mind that it is a client-side tool. The API defines the protocol, and your application implements the file backend that carries out those operations.